Mei manages billing at a property company and is about to switch on a nightly job that issues refunds with nobody reviewing them. Her worry is how far the damage would spread if the job went wrong and kept running.

One part of the what-if-the-scaler-built-this skill is aimed at this case. The skill comes in "What If the Scaler Built This", a Claude marketplace plugin by Lex from SigmaStudioz. Its listing names a runaway check on automation that acts alone, and says that the check includes blast radius, meaning how much a failure would reach. Mei's refund job acts without a person in the loop, so it is the kind of automation that the check targets. She can add the plugin through "Add to Claude" on its claude.com marketplace page.